"Menu ready!" flashes on a food truck owner's phone, and she taps through to an empty folder. A moment later the printable menu is there. The C# backend fetches the Claude agent's files the instant that the agent stops working.

This timing is normal for Claude Managed Agents. When a session (one run of the agent) goes idle, the files that it wrote to `/mnt/session/outputs/` can take a few seconds to show up in the listing. The idle event therefore doesn't guarantee a complete list.

The backend should treat a missing file as a reason to list again. If the menu is absent, it repeats the same beta call, with both `ScopeID` and the `Betas` value that `ScopeID` needs:

```csharp
var files = await client.Beta.Files.List(new() { ScopeID = session.ID, Betas = ["managed-agents-2026-04-01"] });
```

The notification goes out once the expected file appears in the results.